**Checking monthly API credits for Max, Ultra, and Team plans**

Oleg, a backend developer with Claude Max, is prototyping a ticket-sorting script against the API. He has been scrolling through the Claude app's settings to see how much credit he has and when it runs out, and he worries that heavy testing will inflate his subscription bill.

The place to look is the Claude Console. Monthly API credits for Max, Ultra, and Team plans appear on the Billing page of the linked Console organization, meaning the Console organization connected to the plan. All credits are listed there with their amount and expiry date.

His worry about the bill is unfounded, because this API usage is never charged to the Claude plan. Oleg opens the Billing page in his linked Console organization and plans his tests around the expiry date shown.